An events planner at a community arts center keeps all her work in one tool and copies pieces of it into Claude by hand. She would like Claude to work with that tool directly, but she doesn't manage the organization's account and suspects she may lack the option.

Her situation is one of the topics of Anthropic's webinar "Claude for Nonprofits: A Staff Guide to Making Claude Useful on Day One." The session shows three things: what changes once the tool a staff member's work lives in is connected to Claude, how to connect it, and what to ask an admin to switch on if the staff member can't connect it yet. The connection matters because, according to the webinar page, the important work sits in files and donor records that Claude can't yet see. She can watch on demand, then either connect the tool or bring the request to her admin.